Last spring Ingrid, a farm co-operative accountant, found that a total skipped its final row and that year four of a projection used a different calculation from years one to three. She wants to know what an agent is told to look for so such slips get caught.

For financial models, the `xlsx` skill in the Excel demo of Anthropic's claude-agent-sdk-demos repository gives Claude five checks for formula error prevention. Claude is to verify that all cell references are correct, and to check for off-by-one errors in ranges, the kind that dropped Ingrid's last row. It is to ensure formulas are consistent across all projection periods, which covers her year four. It is also to test edge cases such as zero values and negative numbers, and to verify there are no unintended circular references, where a formula ends up depending on itself.